**Time and time zone in a federated agent access report**

The time of the failing request, stated with its time zone, is an item to include when you contact your Anthropic account team about Claude Tag federated agent access, the feature for connecting a gateway, AWS role, Google Cloud identity, or authorization server. Anthropic's logs record why a token was refused or not issued, and the time, together with the connection's name, is enough to find that entry. The token itself must never be sent.